**I'd love a little progress display for my Claude Message Batch, something like "50 done, 30 failed". Does the API tell me that, or just whether the batch is still running?**

You get both from Retrieve a Message Batch, `GET /v1/messages/batches/{message_batch_id}` on the Claude API. The `processing_status` field gives the batch's overall status, and `request_counts` is an object with five named counts: `canceled`, `errored`, `expired`, `processing` and `succeeded`. In the example response they read:

```json
"processing_status": "in_progress",
"request_counts": {
  "canceled": 10,
  "errored": 30,
  "expired": 10,
  "processing": 100,
  "succeeded": 50
}
```

That sample batch has the status `"in_progress"`, with 100 counted as processing, 50 succeeded and 30 errored. Because the endpoint is idempotent and can be polled, your display can refresh by calling it again.